`InvokeRequired` and `Dispatcher.CheckAccess()` are the checks that the Zoom plugin's Windows guide, in Anthropic's knowledge-work-plugins repository, uses before putting a Zoom Video SDK frame on screen. WinForms pairs `InvokeRequired` with `BeginInvoke` to marshal the frame to the UI thread, and WPF pairs `Dispatcher.CheckAccess()` with `Dispatcher.BeginInvoke`. The WinForms form of the pattern is:

```csharp
if (InvokeRequired) {
    BeginInvoke(new Action(() => OnPreviewVideo(sender, e)));
    return;
}
```